The `user.define_outcome` event gives a Claude Managed Agents (beta) session an outcome, which is an end result to reach and a rubric for a grader to score it by. A session supports one outcome at a time. Outcomes can still be chained in sequence: wait for the terminal `span.outcome_evaluation_end` event of the earlier outcome, then send another `user.define_outcome` event to begin the next.